One batched call replaced a separate call for each tool when Claude in Chrome loads its browser tools in Claude Code. Finding a plugin in a marketplace also became a matter of typing into a search bar inside `/plugin`, and the OTEL metric that counts lines of code, `claude_code.lines_of_code.count`, began carrying a `model` attribute. All three changes belong to version 2.1.172 of Claude Code.